**Q: Logins in my Zoom App don't stick. There's no error anywhere, the server just never seems to see the session. What am I missing?**

The likely cause is your cookie settings. A Zoom App runs inside Zoom's embedded browser, which is a different origin. Without `SameSite=None`, that browser won't send cookies to your server, and sessions break silently. `SameSite=None` in turn requires the `Secure` attribute, so both must be set. The Zoom Apps security guide in the partner-built Zoom plugin (`anthropics/knowledge-work-plugins`) shows this with Express `cookie-session`:

```javascript
app.use(require('cookie-session')({
  name: 'session',
  keys: [process.env.SESSION_SECRET],
  maxAge: 24 * 60 * 60 * 1000, // 24 hours
  sameSite: 'none',  // REQUIRED - Zoom embeds your app cross-origin
  secure: true       // REQUIRED - SameSite=None requires Secure
}));
```